On the wiki of a team that builds a chemistry homework checker sits a table from last year: which setting graded best, what an answer cost, and how long it took. The team wants to reuse the table, the system prompt and several skills after switching to `claude-fable-5-2`.

Those numbers describe Claude Fable 5.1 and need measuring again. The team should re-run its effort sweep, testing the levels of the effort parameter (which controls how deeply the model thinks) on its own evals, and then record new cost and latency baselines. Claude Fable 5.2 supports all five effort levels and defaults to `high`.

System prompts, skills and other instructions written for earlier models need review before reuse. One example is "answer directly without deliberating": in Anthropic's testing it didn't stop Claude Fable 5.2 from thinking at `medium` effort and above, so it should be removed.